Before a two-week field trip, a research engineer wants to know whether the Claude Code login on his lab machine will outlast his absence. Until now he has guessed from the day he last signed in.

One shell command gives him the dates:

```bash
claude auth status --text
```

On Claude Code v2.1.318 or later, the output includes a line beginning with `Sign-in` that shows when the claude.ai login in use ends:

```text
Sign-in ends: between 2026-11-20 and 2026-11-23 (2026-11-23T17:04:11.000Z)
```

The line gives an earlier and a later date, and the earlier one is his deadline for signing in again with `/login` or `claude auth login`. He may find no such line at all. It appears only for a claude.ai login, so it is missing for other credentials, and it is also missing when no date is known.